Sam owns a small security camera business and insists he knows nobody at the companies he wants to sell to. He expects every approach to start with a stranger picking up the phone.

The lead-finder skill in Anthropic's Small Business plugin tells Claude to hunt for warm paths, routes to a decision-maker through someone the owner already knows. The method is to cross-check target companies against three things: the owner's existing customer list, shared associations and overlapping geography.

According to the skill's scoring guide, a referral route converts several times better than anything cold, and owners consistently underestimate how many such routes they already have. The scoring reflects this. A shared customer or mutual connection who would make an introduction earns 10, the top reachability score. If one of Sam's current customers would introduce him to a target company, that lead gets the 10.